**Q: To add one more model to the Claude Office add-in's picker, I just put that model in `available_models` and the existing ones stay, yes?**

No, the others would disappear. `available_models` overrides the model picker: when it is set, users see exactly the models listed, in the listed order, and nothing else. Your list therefore has to include every backend model users should keep, not just additions or removals. The key replaces the retired pair `disabled_models` and `additional_models`. If `available_models` is unset or empty, the picker is unchanged. The following value produces a picker with two entries:

```bash
available_models='claude-opus-4-8,claude-sonnet-5'
```